An organization can approach its monthly spend cap on Claude Platform without spending any purchased credits. This happens because credit-funded usage is not exempt from the cap. The credits in question are the monthly API credits that come with Claude Max, Ultra, and Team plans, and claiming them does not alter how rate limits or spend limits operate for the linked Console organization.